Product direction, prioritization, and compliance are among the areas where human judgment still matters most, according to IDC's study of four U.S. organizations using Claude Code. Employees at those organizations retained these decisions and other critical work, while more of the routine software development life cycle work went to Claude Code. The study, which Anthropic sponsored, is the IDC Business Value Solution Brief for Claude Code.